**Top-row walk before the first pass**

The top-row walk is the rightward movement, toward higher effort, that a Claude model × effort staircase search makes when its opening probe fails the quality floor. The opening probe itself is budget-bounded, being the top tier's cheapest cell. What follows is not. An incumbent, the passing cell whose cost limits later probes, exists only after a first pass, so until then the walk along the top row is cost-unbounded by construction. That exposure is the price of using the top row as a regime probe.